**Q: My coding agent writes a lot of SQL for a Postgres app. Is there a Claude plugin aimed at making that code better?**

Yes, pg-aiguide is one. It is a plugin listed in the Claude marketplace at claude.com/marketplace/plugins/pg-aiguide, where the page carries an "Add to Claude" link. The plugin's stated purpose is to give an agent Postgres skills and documentation. In the listing's own words, it "Helps AI coding tools generate better PostgreSQL code." That sentence is the listing's claim about the plugin, and it concerns PostgreSQL specifically. For an app built on Postgres, pg-aiguide matches the need you describe: it supplies the agent with documentation and skills for that database.

**Q: I assumed pg-aiguide only searches the Postgres docs and does nothing else. Is that right?**

No, that leaves out two things. The tagline for pg-aiguide in the Claude marketplace reads "Search pg and Tiger docs, learn database skills", with pg being short for Postgres. So the documentation that an agent can search through the plugin covers Tiger as well as Postgres. Searching is also only half of what the plugin offers, because it lets the agent learn database skills too. An accurate summary is that pg-aiguide gives an agent searchable documentation from two places, Postgres and Tiger, along with database skills to learn.

**Q: pg-aiguide exposes just two tools, correct? Names?**

Correct. The Claude marketplace listing for pg-aiguide, the plugin that gives an agent Postgres skills and documentation, shows two entries under its Tools heading:

- `search_docs`
- `view_skill`

Both names are lowercase with an underscore. They line up with the two activities in the plugin's tagline, "Search pg and Tiger docs, learn database skills": the name `search_docs` matches the documentation search across Postgres (pg) and Tiger docs, and the name `view_skill` matches the database skills. No third tool appears on the pg-aiguide listing.